The **Connect storage** dialog settles two questions for a new Amazon S3 bucket in Enterprise Frontier Safeguards (beta) customer-owned storage. The file to run is the one that this Claude Console dialog gives you, which creates seven IAM roles, and no other. The region to use for everything is the one you entered in the dialog, even if the file's header names another. If you already ran an earlier file that creates roles with fixed names, read the troubleshooting entry "Test setup says that Anthropic could not assume the verify role".